**Pasting an API key into a header fails**

Fatima, a developer at a property management company, protects her lease-lookup MCP server with one fixed key. She tries to add it as `X-API-Key` under "Headers" in the Enterprise Admin Console so leasing agents can use the server from Claude in Outlook. The console refuses the header and suggests a headers helper script.

That suggestion won't help here. The Claude for Microsoft 365 add-in needs "Headers helper script" to be empty, so adding a script removes the server from the add-in. The console also refuses other headers that look like credentials, such as `Authorization`. With sign-in through the console, the add-in has no supported way to send a fixed key or token.

Fatima should use OAuth sign-in. She sets "OAuth" to "Auto-register (dynamic client registration)", with an authorization server that supports dynamic client registration, and each agent selects "Connect" in the "Connectors" menu.